**Is thinking described the same way for every current Claude model?**

*I believed the whole lineup was identical here. And I figured all current models share one knowledge date too.*

Neither holds. Claude Fable 5.2, Claude Opus 5.6, Claude Sonnet 5.6 and the legacy Claude Opus 5.5 are all listed as "Adaptive (always on)". Claude Haiku 5.5 is the exception: its entry says "Adaptive", with no "always on" attached. Adaptive thinking means the model decides how much to think, steered by the effort parameter.

Reliable knowledge cutoffs vary as well. Claude Haiku 5.5 and Claude Fable 5.2 are both at June 2026, while Claude Sonnet 5.6 reaches October 2026. The priciest of those three, Claude Fable 5.2, doesn't have the latest cutoff.